**Q: Users paste exact error logs, and I don't want the newest one reduced to a paraphrase when the API compacts. Any way around that?**

Yes. Threshold compaction (beta, header `compact-2026-01-12`) can pause once it has written the summary. Add the flag to the `compact_20260112` edit, shown here in Python:

```python
{
    "type": "compact_20260112",
    "trigger": {"type": "input_tokens", "value": 100000},
    "pause_after_compaction": True,
}
```

Then put the recent turns back, verbatim, after the returned `compaction` block.

Async tools add two checks at every compaction, before you replace anything. First, was a tool call still running at the block, meaning its latest `tool_result` has `status: "running"`? Second, does a message you're keeping contain a `tool_result` for a call made before the kept messages? If either is true, hold on to your original message list.